An HR coordinator keeps reissuing a new-hire guide each time the benefits program changes, and staff end up holding outdated copies. The underlying benefits deck and process docs sit in Google Drive.

Anthropic's Artifacts page gives an example of this with Claude Docs, one of the tools for making content through a conversation with Claude. The guide is built from the benefits deck and process docs already in Google Drive, starting from this prompt:

```
Turn our benefits outline into a Field Ops onboarding guide for the hires starting before the portal launch. Show the owner and status for each step, and change the guide when the program does.
```

When the benefits deck changes, the user asks Claude to update the guide. Everyone keeps the same link, so the coordinator has no new address to circulate.